**Q: I learn better by watching. Is there a short demo of handing work off to Claude Cowork and putting it on a schedule?**

Claude Academy has one. The tutorial is called "Delegating and scheduling tasks in Claude Cowork," and it is a 4-minute video. It demonstrates two things. First, it shows how to prepare for a major call with Claude Cowork by pulling context from your calendar, Slack, email and past meeting notes. Second, it shows how to set up recurring tasks, which run automatically on your preferred schedule. You can find it at https://academy.claude.com/tutorials/delegating-and-scheduling-tasks-in-claude-cowork.